**Q: I've built plenty of revenue models, but I'm curious how Anthropic's initiating-coverage skill lays out its product table. What rows does it use, and where does services revenue go?**

Task 2 of the initiating-coverage skill, in the equity-research plugin of Anthropic's financial-services repository, gives each product category its own block. A block lists the sub-products, then a category total, the category's % of total revenue and its year-over-year (YoY) growth %. Services revenue and other revenue each get a separate row after the product blocks, above total revenue and total revenue growth %. With the year columns omitted, the row labels read:

```
Product Category A
  Sub-product A1
  Sub-product A2
  Sub-product A3
  Category A Total
  % of Total Rev
  YoY Growth %

Product Category B
  [Similar structure]

[Continue for all product categories]

Services Revenue
Other Revenue

TOTAL REVENUE
Total Revenue Growth %
```